The console you work in indicates which Google Cloud offering of Claude you have. Finding Claude models in Model Garden and managing them in the Google Cloud console points to Claude Models on Google Cloud (Google managed). Seeing the **Anthropic managed** option, and opening the Claude Console (`platform.claude.com`) from the Google Cloud console for management, points to Claude Models on Google Cloud (Anthropic managed).